After a Windows rollout, a systems administrator at an architecture firm finds last month's copies of everyone's Claude folders still sitting on an open file share. A colleague suggests keeping them there "just in case" and pasting them back if a user's history goes missing.

Both ideas are wrong for Claude Desktop on third-party (3P). A backup of `C:\Users\<user>\AppData\Local\Claude-3p` and `C:\Users\<user>\AppData\Local\Packages\Claude_pzs8sxrjxfjjc\LocalCache`, taken before a package change, contains full conversations and sign-ins. It must be encrypted, access to it must be restricted, and it should be deleted once it is no longer needed.

Restoring is not a copy-and-paste job either. If data has to come back from the backup, the administrator contacts the firm's Anthropic representative.